**When does a download's location on disk show up in what the browser toolset reports?**

Only when two conditions hold together. In the browser toolset of the Anthropic Python and TypeScript SDKs (beta), the SDK puts a download's `path` in the state report if the file policy's `expose_download_paths` (`exposeDownloadPaths` in TypeScript) is true and the file sits inside the download directory you configured. With the flag false, or with a file saved anywhere else, the `path` is left out.

```python
from anthropic.tools.browser import BetaLocalFilePolicy

file_policy = BetaLocalFilePolicy(
    upload_roots=["/task/uploads"],
    download_dir="/task/downloads",
    expose_download_paths=True,
)
```

Under this policy, a file saved in `/task/downloads` has its `path` reported, and one saved in `/tmp` doesn't.